A service designer is drafting a tool that guesses a customer's problem before staff pick up the phone. He has two open questions: what the tool should show when it isn't sure, and what becomes of its guess afterwards. Capitec Pulse offers one answer to each. It is the system that Capitec, the South African bank in Anthropic's customer case study, runs on Claude through Amazon Bedrock to assemble a picture of what has probably gone wrong for a caller. Where it cannot anticipate the problem, it stays quiet. Group CIO Andrew Baker stated the principle as "Let's either be accurate or say nothing." As for the guess, Capitec Pulse holds the picture in memory and destroys it the moment the call ends.